"This workspace is connected to a different Claude organization" is a direct message Claude sends in Slack when a Claude Tag account connection is refused. It follows selecting **Connect Claude account**, at which point the browser page declines the connection. The cause is that the Claude account belongs to an organization other than the one the Slack workspace is paired with. Connect an account from the paired organization instead, and sign out at claude.ai first if the browser is signed in to another Claude account.